# Worked example: reading a role change from the Claude for Government Compliance API

The Compliance API in Claude for Government is a read-only feed of administrative audit events. An analyst finds this record in the feed:

```json
{
  "id": "activity_01js1example000000000000",
  "type": "user.role_changed",
  "created_at": "2026-07-02T09:18:33.205Z",
  "organization_id": "org_00000000-0000-0000-0000-000000000000",
  "organization_uuid": "00000000-0000-0000-0000-000000000000",
  "actor": {
    "type": "user_actor",
    "user_id": "usr_00000000-0000-0000-0000-000000000001",
    "email_address": "tenant-admin@agency.example.com"
  },
  "user_id": "usr_00000000-0000-0000-0000-000000000002",
  "user_email": "person@agency.example.com",
  "old": "owner",
  "new": "primary_owner",
  "by_tenant_admin": true
}
```

**Who acted?** The `actor` block answers this. Its type is `user_actor`, so one of the agency's own users did it, and `actor.user_id` and `actor.email_address` name that person as tenant-admin@agency.example.com. Had Anthropic personnel or an automated system performed the action, the actor would be `anthropic_actor`, which deliberately carries no individual identity.

**Who was affected?** The top-level `user_id` and `user_email` fields, present on every `user.*` event, identify the user the event is about. Here they point to person@agency.example.com, a different person from the actor. The ID uses the same `usr_` format as `actor.user_id`, and the email is the address the user had when the event happened. A SIEM (security information and event management system) can match these fields to a directory entry with no extra lookup.

**What changed?** The `old` and `new` fields show a move from `owner` to `primary_owner`.

**Why is `by_tenant_admin` there?** On `user.role_changed` and `user.seat_tier_changed`, the value `true` marks a change that an Owner can't make, carried out by a tenant administrator who isn't a Primary Owner of the organization. Granting the Primary Owner role is such a change. In any other case the field is left out of the event.